**Claude tried to print a huge log file in the code execution sandbox, and I got `output_file_too_large` back. Is my file over some upload limit?**

The code refers to the command's output. `output_file_too_large` comes from the bash sub-tool (`bash_code_execution`) of the code execution tool, and it means the command output exceeded the maximum size. Asking Claude to print only part of the log, for example by piping it through `head`, keeps the output smaller.

This is one of two error codes tied to a single sub-tool. The other is `file_not_found`, which belongs to the text editor sub-tool (`text_editor_code_execution`). You see it when a view or edit operation targets a file that doesn't exist.